The Get Compliance Role endpoint of the Claude API is shown authenticating with a compliance API key passed as a bearer token. The key is read from the environment variable `ANTHROPIC_COMPLIANCE_API_KEY` and placed in the `Authorization` header:

```bash
-H "Authorization: Bearer $ANTHROPIC_COMPLIANCE_API_KEY"
```

The endpoint also defines an optional `x-api-key` header, but the reference example for `GET /v1/compliance/organizations/{org_uuid}/roles/{role_id}` does not send it.